`list_tabs` shows Claude the tab inventory in the Claude API's browser use tool (`browser_toolset_20260801`). Your executor returns a `browser_state` block, and the API renders its `tabs` array under the heading `Available tabs:`. Each tab gets one line, indented two spaces, with the `tab_id`, the quoted title, and the URL in parentheses. Only the active tab has `(current)` appended:

```text
Available tabs:
  • tab_id tab-1: "Documentation" (https://example.com/docs) (current)
  • tab_id tab-2: "Pricing" (https://example.com/pricing)
```

An empty `tabs` array renders as `No tabs available`.